A support lead and two developers have spent the morning in a chat thread narrowing down why an export button fails. The details are all there, and nobody wants to retype them into another tool to get a fix started.

Work can be handed to Claude Code directly from Slack. One of them tags @Claude in the thread with the bug report; a feature request works the same way. Claude reads the whole thread, so the earlier discussion comes along with the request. It works through the task in stages and then posts the pull request back in the same thread.

Everything stays in the channel history, where the team can see it.